`json.dumps(d, sort_keys=True)` gives Python code a deterministic way to serialize data that goes into a Claude API prompt prefix. Prompt caching compares exact bytes, so the same data must always render as the same text. A dump without sorted keys is non-deterministic, and so is iterating a `set`; either can silently change the prefix and break caching.

```python
json.dumps(d)                  # prefix bytes may differ
json.dumps(d, sort_keys=True)  # deterministic
```